**The `script:` of the `claude-vertex` GitLab job**

The `script:` section of `claude-vertex`, the example GitLab CI/CD job (beta integration) for running Claude Code on Google Cloud's Agent Platform, has two steps. It runs `/bin/gitlab-mcp-server || true`, then calls `claude` with inline instructions through `-p`. The region falls back to `us-east5`, and the task falls back to a default when `AI_FLOW_INPUT` has no value. The job is triggered by the rule `$CI_PIPELINE_SOURCE == "web"`.

```yaml
rules:
  - if: '$CI_PIPELINE_SOURCE == "web"'
script:
  - /bin/gitlab-mcp-server || true
  - >
    CLOUD_ML_REGION="${CLOUD_ML_REGION:-us-east5}"
    claude
    -p "Task: ${AI_FLOW_INPUT:-'Review and update code as requested'}"
    --permission-mode acceptEdits
    --allowedTools "Bash Read Edit Write mcp__gitlab"
    --debug
```